**When a session pauses at its spending limit, where do I see what it ended up costing?**

Look at the event just before the pause. When a Claude Managed Agents session hits its spend cap, it emits `session.status_idle` with `stop_reason.type` set to `budget_reached`, and a `session.usage` event with the final cost comes immediately ahead of it. A loop that breaks on the idle has therefore already received the cost, so keep the usage event as it passes. In TypeScript, with `stream` as the session's open event stream:

```ts
let lastUsage
for await (const event of stream) {
  if (event.type === 'session.usage') lastUsage = event
  if (event.type === 'session.status_terminated') break
  if (event.type === 'session.status_idle' &&
      event.stop_reason.type !== 'requires_action') break
}
```